Fatima connects her editor plugin to two servers, one run by the backend team and one by the mobile team. Both offer a workflow called `code-review`. Her plugin stores workflows in a table keyed by name, so whichever server answers last overwrites the other, and backend engineers get mobile advice without any notice.

These workflows are skills (directories containing a `SKILL.md` file) served through the MCP Skills extension (`io.modelcontextprotocol/skills`), and her plugin is the host. Hosts MUST prevent skills with the same name from silently replacing one another.

A name-only table cannot meet that rule. In the extension's loading flow, a skill is selected by server and URI, the host retains the entry under that pair, and available skills are presented with their origins. Fatima can key her table the same way, so that both `code-review` skills remain distinct.